Among its Claude Console duties, the Admin API manages workspaces and members from code. Every Console organization has a default workspace and can add more, and an added workspace can have its own members and its own spend and rate limits. Each member has one organization role, such as admin or developer, plus a role in each workspace they can use. A program gets an Admin API key or token first and then calls the Admin API.